Suppose two Claude API requests are identical except for one byte at position N of the rendered prompt. Every cache breakpoint located at N or later is invalidated by that difference. This happens because prompt caching derives its key byte for byte from the rendered prompt, running from the start up to each block marked with `cache_control`. One differing byte inside that span is enough to break the match.